# Claude Code 2.1.337 compared by where it runs

Several changes in version 2.1.337 of Claude Code, Anthropic's agentic coding tool, apply only in certain places.

| Where | Change | Condition or detail |
|---|---|---|
| Terminal | `/plugin install <git address>` installs a plugin for immediate use | Takes a typed or pasted `git@`, `https://` or `owner/repo` address |
| Terminal | Picture cards for mods | A `Button` can hold `Box` and `Image` elements as one control |
| Desktop, cloud, Remote Control | "Run in background" for a running skill | Not on third-party providers; `background: false` in the skill's frontmatter keeps it in the conversation |
| VS Code | Saving a proposed diff accepts the edit | No click in the diff is needed first |
| VS Code | `vscode://anthropic.claude-code/open` links | Prompts over 5,000 characters are accepted again |
| VS Code | Plugin installs ask fewer questions | Only required options with no default; no restart banner after saving |

The release notes name no particular place for some other changes. Mods, which show their own panes and controls, gained four further features: `overflowY="scroll"` for a pane, unbound chords in `ui.key`, a spinner for a `Progress` that is running, and file paths in a mod's Markdown that can be clicked.

The conversation display changed too. Most warnings, errors and notices now begin with a ∷ mark, which makes them easier to distinguish from Claude's replies.